Marcus leads a small backend team and wants Claude connected to their repository on GitHub. He was about to piece together the app installation, workflow files and secrets by hand.

Claude Code's `/install-github-app` command guides that setup. It installs the Claude GitHub App for a repository, walking him through selecting a repo and configuring the integration, with an optional step to set up GitHub Actions workflows and secrets:

```
/install-github-app
```

The command works only with github.com repositories. Marcus also has an older service hosted on gitlab.com, and there the result differs: when a repository's git remote is on gitlab.com or bitbucket.org, the command prints a notice and exits instead of starting setup. To run Claude Code from GitLab pipelines, he should turn to Claude Code's GitLab CI/CD integration.